**Renaming risk with Claude Tag channel rules**

A Claude Tag channel rule grants its bundle in every Slack channel Claude is in whose name matches a pattern, so anyone able to rename a channel can move it into or out of that pattern. Renaming a channel into the pattern also lets Claude use the bundle's federated connections there, unless the channel includes a guest or is shared outside its workspace. Keep elevated credentials out of broad patterns. For name shapes that should never carry access, add a blocked channel pattern, which keeps those channels off-limits except in some Enterprise Grid setups.